Closing the Claude Desktop app or letting a computer sleep doesn't stop most recurring Claude Cowork work from running on time. The runs happen remotely and rely on the person's connectors and the files saved to their Claude account. Work tied to a chosen folder behaves differently, since it needs an awake computer with Claude Desktop open. This remote execution is how scheduled tasks operate in Cowork.